**Q: My understanding is that the Claude for Financial Advisors plugin won't mix two clients in one CAISey conversation, and starts a fresh one if the topic moves to another household. Have I got that right?**

Yes. The CAISey rules in Anthropic's Claude for Financial Advisors plugin, kept in `providers/cais/ask-caisey.md`, set one subject per thread. CAISey is CAIS's assistant, and each call to its `ask_caisey` tool opens or continues a thread in the advisor's CAISey history. A question about another household goes in a new thread. The same applies to a question about a fund with no client named: if Claude has been asking about one household's positions and then needs a fund's redemption terms with no client attached, that fund question opens its own thread.